Skill 9, the meta-framework of the scientific-problem-selection skill in Anthropic's Bio-Research plugin, gives time estimates for its complete workflow through Skills 1-8. Done intensively, the workflow takes 1 week of focused, full-time work. Distributed around other commitments, it takes 4-6 weeks. Iterations add 50% more time. The meta-framework justifies the cost with the line "You'll invest time once to save years of potential missteps."